Mei analyzes survey data in VS Code and has two requests for her IT administrator. She wants Claude to run with her project's Python setup active, and she wants the sign-in prompts to stop, since her company reaches Claude through a third-party provider.

Two startup settings in the Claude Code VS Code extension cover this. `claudeCode.usePythonEnvironment` activates the workspace's Python environment when running Claude. It defaults to `true`, but it requires the Python extension, so the administrator checks that Mei has that extension installed. `claudeCode.disableLoginPrompt` skips authentication prompts and is meant for third-party provider setups like hers. Its default is `false`, so it has to be turned on:

```json
"claudeCode.usePythonEnvironment": true,
"claudeCode.disableLoginPrompt": true
```

Either setting can be found by searching VS Code's settings for its full name.